The first time Notion made an Opus model available in Notion Agent, it had several reasons, as given by AI Lead Engineer Sarah Sachs. The model interpreted what users actually want and produced shareable content on the first try, and it paired that with speed, token efficiency and what she called "surprisingly low cost." The Claude model Sachs was describing in Anthropic's case study of Notion is Opus 4.6.